Unstructured Transform, the Claude marketplace plugin that turns documents such as PDFs, Word files and scanned images into structured data, sets two limits on each request. A request handles up to 10 files, and each file can be up to 50 MB. The work itself is submitted as an asynchronous job, with results delivered through a short-lived download link.